**Design note: admitting Google accounts to a self-hosted Claude Managed Agents server**

*Context.* We want a few named people to call our self-hosted Claude Managed Agents server with Google-issued OpenID Connect (OIDC) tokens. The provider is described by an issuer entry under `auth.issuers` in the settings file, where `roles` maps values from the token to `admin`, `developer`, or `user`.

*Risk.* Google uses one issuer URL for all its customers, as GitHub Actions does. Someone outside our organization can obtain a token for our audience. Matching `issuer_url` and `audiences` thus says nothing about membership, and exclusion rests entirely on `roles`.

*Claim selection.* The `groups_claim` setting must name a claim whose values belong to our callers alone. Google tokens contain no groups, so we use `sub`. We rejected `email` because a company address can be attached to a personal account. If we later add GitHub Actions, its entry would use `repository_owner_id`.

*Entry rules.* Every permitted `sub` value is written as a quoted `group` without the wildcards `*` or `?`. No other `roles` entries remain, and `default_role` is left unset. The relevant part of the entry, with a placeholder subject, is:

```yaml
groups_claim: sub
roles:
  - group: "100000000000000000001"
    role: user
```

*Interaction with custom authorization.* There is a proposal to replace the built-in roles with our own authorization service. In that configuration the server no longer reads `roles`, so the list above would stop protecting us. The authorization service would have to refuse outsiders' Google tokens itself.